**What computer use does in Claude Desktop**

Computer use, a beta feature of Claude's Team and Enterprise plans, has Claude take screenshots and work in apps. It becomes active only when the organization turns it on. Each member approves the apps that Claude works in, and this happens in Claude Desktop, which supports the feature on both Mac and Windows. Anthropic announced the beta on November 20, 2026.